`CreateSprintSchema` holds the input for a new sprint in Canopy, the JIRA-like app specified by the build plan in Anthropic's archived `riv2025-long-horizon-coding-agent-demo` repository. The Zod schema requires a `projectId` and a `name` of 1 to 100 characters, and leaves `goal`, `startDate` and `endDate` optional. The full `SprintSchema` extends it with `status` (default 'future'), an optional `completedAt` and `velocity` (default 0).

```typescript
export const CreateSprintSchema = z.object({
  projectId: z.string().uuid(),
  name: z.string().min(1).max(100),
  goal: z.string().optional(),
  startDate: z.string().datetime().optional(),
  endDate: z.string().datetime().optional(),
});
```